Two roommates work at different law school clinics that both use the legal-clinic plugin from Anthropic's claude-for-legal repository. One sees her draft sent off to wait for her professor, the other gets a warning in capitals, and they wonder why. The `/legal-clinic:draft` skill routes each draft by the supervision style set in the clinic's CLAUDE.md configuration file:

- **Formal queue:** the draft goes to the queue, and the student sees "queued for [Professor]".
- **Configurable flags:** if the document type is a flag trigger, as court filings usually are, the output includes "CHECK WITH [PROFESSOR] BEFORE FILING".
- **Lighter-touch:** the draft gets the standard safeguard label and no additional gate.

Their clinics picked the first and second styles. Even under lighter-touch supervision, court filings still go to the professor before filing, per the clinic's existing supervision structure.